**Will our year-old Console admin key catch up once the Compliance API toggle is on?**

*We run a standalone Claude Console organization. I plan to switch on the Compliance API this week and keep using the `sk-ant-admin01-...` key we already have for the Activity Feed.*

It won't catch up. A Console Admin API key receives its Compliance API scopes at the moment of creation and never gains more. The `read:compliance_activities` scope, which the Activity Feed requires, is granted only to keys created while the Compliance API is on for the organization. A key made while it was off stays without that scope.

Enable the Compliance API for your Claude Console organization first, since no Admin API key can call the Activity Feed until then. Afterwards, create a new Admin API key and use that one.